**Porting a "thinking off" setting to Claude Sonnet 5.5**

Code that sends `{"type": "disabled"}` stops working when pointed at Claude Sonnet 5.5. The Claude API rejects it with a message that begins:

```text
To turn thinking off on this model, send "thinking": {"type": "between_tools"} instead of {"type": "disabled"}.
```

Follow that advice with effort kept at `high` or lower. Apply it for this model alone: all other models answer the new value with a 400 that starts `"thinking.type.between_tools" is not supported for this model.` For Claude Sonnet 5.5, skipping up-front thinking means `between_tools`.